The log of a supply-chain forecasting agent is supposed to record each time a second model weighed in. The developer reused a parser from an older project that scans replies for a particular result block, and the log stays empty even though consulting is enabled.

The agent runs on Claude Managed Agents, where the advisor (the second model, configured as the `advisor` member of the agent's `multiagent` block) reports differently. Its advice is delivered as thread events on the session's event stream. It does not arrive as `advisor_tool_result` blocks.

Those blocks belong to the beta advisor tool (`advisor-tool-2026-03-01`) called through `client.beta.messages.create(...)`, where they appear in `response.content`. A parser written for that route finds nothing in a Managed Agents session. The logger should read the session's event stream and take the advice from its thread events.